Intuit QuickBooks in Claude is a plugin for doing bookkeeping in QuickBooks directly from Claude. With it, a user can categorize transactions, reconcile accounts, and manage bills. The plugin is offered in the United States for all Claude plans on web and desktop, and some of its features depend on the QuickBooks plan the user has. On Team and Enterprise plans, an Owner or Primary Owner needs to add the plugin and connector first.